**The idea of Claude clicking around my desktop makes me a bit nervous. What is that feature called, and how much control do I keep?**

It's called computer use. It lets Claude interact directly with your screen to open apps, navigate your browser or run tools. Anthropic says that when Claude does interact with the screen, it is designed to ask permission before accessing each application. You can see what it's doing, and you can stop it at any step. Computer use is in research preview for both Claude Cowork, Anthropic's product for non-coding knowledge work, and Claude Code, its product for software engineering.